A desktop screenwriting tool ships updates twice a year. Its parser for Claude's live replies has a fixed list of message kinds and throws an exception on anything else. A reviewer asks whether that strictness is safe for software that stays installed for months.

It is a risk. The versioning policy of the Claude API allows new event types to be added to Messages API streams, and code that consumes a stream should handle unknown types gracefully. Each server-sent event carries its `type` in its JSON data, so the parser can act on the types it knows and pass over the rest:

```python
def handle(event):
    if event["type"] == "content_block_delta":
        apply_delta(event)
    elif event["type"] == "error":
        report(event["error"])
    elif event["type"] == "message_stop":
        finish()
    # any other type: keep reading
```

Here `apply_delta`, `report` and `finish` are the tool's own functions.